**A permission error on the very first request**

A developer's invoice-sorting service runs under a service account on Google Cloud. Its first call to Claude comes back with a permission error.

For Claude Models on Google Cloud (Anthropic managed), the Claude API run by Anthropic, there are two things to check. One is whether `claude.googleapis.com` is enabled on the project being called. The other is whether the caller holds `roles/claude.user` or `roles/claude.admin` on that same project; `roles/claude.viewer` is read-only. This command grants the user role to a service account:

```bash
gcloud projects add-iam-policy-binding my-project-id \
  --member="serviceAccount:my-app@my-project-id.iam.gserviceaccount.com" \
  --role="roles/claude.user"
```

He swaps in his own project ID and service account. A new grant or a newly enabled service can take a moment to apply, so if he has just made either change, he should wait briefly and retry.